The `status` field in the response to `POST /v1/dreams/{dream_id}/cancel` shows `canceled`, with one exception: the dream may have reached `completed` or `failed` first, and then the response does not show `canceled`. This endpoint, Cancel a Dream, is part of the Claude API's research-preview Dreams API, where a dream is an asynchronous job that writes a reorganized version of a memory store.